Three paused responses in a row mean that all three must travel, in sequence, in the `messages` of the next Claude API request. None of them repeats what came before, so skipping one loses its work and may cause a 400 error. A resumed turn with server tools such as web search can be interrupted again, which is why code keeps continuing, up to a cap on attempts, until `stop_reason` is something other than `pause_turn`.